**What's the "Fix with Claude Code" box for?**

*Noticed it on a risk detection finding for our self-hosted Claude Managed Agents agent. Never touched it.*

It is one of two ways to apply the fix. The area holds a prompt for Claude Code: click **Show full prompt** to read it, and use **Open in** to send it to Claude Code. If you prefer to make the change yourself, click **Open agent** and edit the agent directly.

Whichever route you take, changing the agent isn't the last step. Existing sessions keep the tools that they started with, so they still have to be updated or archived. Archiving can't be undone and can lose the session's files.